None of the mods Dmitri installed in Claude Code do anything, and they come from different authors. Since they all fail together, he suspects his setup rather than their code. From a folder that holds no mod, he runs this in his shell:

```bash
claude plugin test
```

The reply includes `hooks modules are turned off here`. That wording means a setting is blocking his mods, and there are two possible origins: `disableAllHooks` in his own settings, or his organization's policy.

Dmitri looks through his own Claude Code settings for `disableAllHooks` first. If it isn't there, the block comes from his organization's policy. For comparison, a setup that lets mods load makes the same command print a message including `no hooks module to load`, although the command doesn't report an organization's `allowManagedModsOnly` setting.